Plugin management for Claude Tag Bundles belongs to the Claude Tag API, which is in beta under the header `experimental-claude-tag-2026-10-21`. A Bundle gives Claude tools in the Slack channels and workspaces it's attached to, and it can load plugins into Claude's sessions there. With this feature, an organization's own systems can read a Bundle's plugins, add to them, and remove them. Only Claude Enterprise organizations have access to the API.